**How to fetch a Workspace from the Claude API with curl**

These steps call the beta Get Workspace endpoint of the Claude API directly, at `api.anthropic.com`.

1. Put the Workspace's ID in the shell variable `WORKSPACE_ID`. This string fills `workspace_id`, the endpoint's single path parameter. In the example response for this endpoint, a Workspace ID begins with `wrkspc_`, as in `wrkspc_01AbCdEfGhJkLmNpQrStUvWx`.
2. Put your API key in `ANTHROPIC_API_KEY`. The request sends it as a Bearer token in the `Authorization` header.
3. Run the request:

```bash
curl https://api.anthropic.com/v1/organizations/workspaces/$WORKSPACE_ID \
    -H 'anthropic-version: 2026-10-21' \
    -H "Authorization: Bearer $ANTHROPIC_API_KEY"
```

4. Check the result. Success is HTTP 200 with a `BetaWorkspace` object in JSON, and its `type` reads `"workspace"`.

When you copy an ID out of a saved response for step 1, take it from the `id` field. The example response carries three other identifiers that look different. `external_key_id` starts with `ekey_`, `user_profile_id` starts with `uprof_`, and `compartment_id` is a UUID such as `f8a7b6c5-4d3e-4f1a-8b9c-0d1e2f3a4b5c`. The path parameter asks for the ID of the Workspace itself, which is the value with the `wrkspc_` prefix in that example.